A market analyst has Claude gather industry news before dawn, and he is tired of finding the job paused on a permission question. He wants it to run straight through, and he needs to know what oversight he would give up.

Some scheduled tasks in Claude Cowork, the feature that repeats work on a schedule, can run in an approval mode called **Skip all approvals**. Not every task offers it.

The name overstates things in one respect: Claude still asks before using any connector tool that the person has set to **Always ask**. A connector tool is an action in a connected app. For most other actions, Claude doesn't pause to ask, and nothing checks those actions automatically.

Before choosing this mode, the analyst reviews what his task can do. Scheduled tasks run unwatched, so he keeps out anything that is difficult to undo, such as purchases or messages sent on his behalf.